"How do I load what I saved last week, and how do I save the new version?" Tomás, a freelance developer, asks this while writing a TypeScript listener (a script triggered by events such as incoming mail) for the email-agent demo in anthropics/claude-agent-sdk-demos.

The demo's UI State and Components Specification answers with two methods on the `uiState` object that it adds to `ListenerContext`:

```typescript
uiState: {
  get<T>(stateId: string): Promise<T | null>;
  set<T>(stateId: string, data: T): Promise<void>;
};
```

UI state is structured data stored in the database under a state ID, and it survives across sessions. `get` takes that ID and resolves either to a value of type `T` or to `null`, so Tomás has to handle the empty case. `set` takes the ID plus the data and resolves to nothing. Both are generic, which lets him pass his own state type, and both return promises that he awaits.